**Q: I'd love to give our shop managers an assistant, but made-up revenue numbers scare me. How does the merchant agent in anthropics/commerce-agents deal with that?**

It treats text and cards separately. For text, the prompt has a rule that any figure comes from a tool result in the same conversation. That is a prompt rule, and eval cases grade it.

For cards, the check is in code. The `present_metrics` component joins each pick from the snapshot, a queried series, a campaign or a recorded analysis, and drops the rest with a note. This happens in `resolve_metrics` in `merchant_agent/enrichment.py`, and the result is that a card never carries a model-authored figure.